**The `x-amz-security-token` header**

`x-amz-security-token` is the request header that carries the AWS session token in the curl call for Update a Telemetry Destination on Claude Platform on AWS. That beta operation changes an OpenTelemetry destination's settings, state or workspace coverage. The header's value comes from the `AWS_SESSION_TOKEN` variable:

```bash
-H "x-amz-security-token: $AWS_SESSION_TOKEN"
```

It accompanies the SigV4 signing options `--aws-sigv4` and `--user`, which hold the region, the service name and the access key pair.